Tasks in a Claude project sometimes need tools installed before the work can be done. With Projects, a public beta on Pro, Max, Ultra, Team, and Enterprise plans, Claude gives each task its own thread, and unless you let it run on your computer, that thread is a Claude Code cloud session. Installing tools for these cloud threads happens through the cloud environment's configuration: you put the installation in the environment's setup script.